**Continuity across segments in the QuickDesign CLI skill**

A video assembled from several generated segments has to keep both its sound and its picture consistent. The QuickDesign CLI skill, published as `quickdesign` in the anthropics/claude-plugins-community repository, gives Claude one rule that bears on each.

Sound is carried forward by voice continuity: the audio of segment 1 is handed to later segments through the `--reference-audio` flag. The consequence is that a wrong voice, a wrong avatar identity, a mispronounced word or off-brand framing in the first segment passes to all the others. Rule 9 therefore halts a multi-segment plan after segment 1 until the user has visually approved it. The skill prices the risk with a plan of four segments at roughly 250 credits apiece, about 1,000 credits in total, of which about 750 are lost if segments 2 to 4 follow a broken opener automatically. That multiplier does not depend on the user's patience, so the gate stays in place in auto mode.

The picture is held steady by Rule 10, under which the camera does not move unless the user explicitly asks. Documentary-style UGC (user-generated content), such as a street interview, kitchen demo, founder POV, customer testimonial or vlog-style clip, reads as one continuous camera point. Framing and distance stay the same, the avatar stays in roughly the same position, and only hand position, gaze or expression shifts between segments.

The skill marks several departures as wrong defaults: a mid-shot, over-shoulder, close-up sequence; "Push in slowly on the speaker"; a cut to a product close-up on the punchline; and segment references from the image-edit model `nano-banana-2` that each show the same person at a different angle. It says these give a "shot-by-Director-of-Photography" feel that destroys UGC authenticity.